**Q: An old snippet in my notes says `vertex-2023-10-16` is the only version string Google's side accepts. Still true, and where does it go?**

It's one of two accepted values. For a cURL call to Claude Models on Google Cloud (Google managed), set `anthropic_version` to either `vertex-2023-10-16` or API version `2026-10-21`. Send it as a field in the request body, not as a header:

```json
{
  "anthropic_version": "2026-10-21",
  "max_tokens": 1024,
  "messages": [{"role": "user", "content": "Summarize the water cycle."}]
}
```

The body has no `model` field because the endpoint URL names the model. None of this is your job when you use the Anthropic SDK. The SDK fills in `anthropic_version` on its own, choosing the same API version that it uses with the Claude API.